**Two hazards when building PHP Managed Agents objects after the upgrade**

Creating a text block for Claude Managed Agents (beta) takes only its text in the PHP SDK for API version `2026-10-21`, because the fixed `type` is now a string with a default. Old calls can go wrong in two ways. Named-argument code that still passes `type:` makes PHP throw "Unknown named parameter". Positional code must account for every later argument sitting one position earlier. The old `ManagedAgentsTextBlock::with(text: 'Hello Claude!', type: Type::TEXT)` is now:

```php
ManagedAgentsTextBlock::with(text: 'Hello Claude!');
```